The Working Session of the Model Context Protocol (MCP) Inspector V2 Working Group is a 60-minute meeting for technical discussion and proposal review. It takes place weekly on Wednesdays at 11:00 America/New_York, at meet.modelcontextprotocol.io/tag/inspector-v2-wg. Agendas are posted at least 7 days in advance. Notes are published to the "Meeting Notes — Inspector V2 WG" discussion category in the `modelcontextprotocol/modelcontextprotocol` repository.